**Q: My system prompt is only about 700 tokens. Which Claude models would even cache something that small?**

The newest ones, whose minimum cacheable prefix is 512 tokens, the lowest of any Claude model:

- Claude Opus 5, Claude Opus 5.5 and Claude Opus 5.6
- Claude Fable 5, Claude Fable 5.1 and Claude Fable 5.2
- Claude Mythos 5, Claude Mythos 5.1 and Claude Mythos 5.2
- Claude Sonnet 5.5 and Claude Sonnet 5.6
- Claude Haiku 5.5

Check the prompt caching docs before relying on these values. Claude Sonnet 5 is not on the list; it needs 1024 tokens. On any model with a higher minimum, a 700-token prefix marked with `cache_control` is skipped without an error, and `cache_creation_input_tokens` comes back as 0.